An energy utility's field-service team moved its Claude Enterprise MCP tunnel to a new self-supplied certificate authority (CA), then decided to return to the previous one.

Going back is possible while the old CA is active and has more than 90 days left, since setup refuses a CA expiring sooner.

On Helm, set `certificates.caSecret` to the old Secret name, run setup again (`setup.force=true`), and repeat the certificate check and restart with the old `ca.crt`. On Docker Compose, repeat the install-and-setup step and the check with the old CA's files, and copy the certificate to each added host.

All of this must finish before anyone revokes the new CA, and the old CA stays unrevoked. Afterward, revoke the certificate that is now unused. Helm installs also delete the new Secret.